**Can the summary be edited before it is sent back?**

A developer might want to trim or reword Claude's summary of an agent's conversation before reusing it. The Claude API doesn't allow this: any modified block is rejected. The reason is that the compaction block returned by server-side compaction, a beta feature enabled with the header `compact-2026-09-04`, carries a signature alongside the plain-text summary. Return the block untouched, as the content of the assistant message that replaces the old conversation.